# Decision guide: adding certificate trust to a tunnel on the Claude API

These questions come up when a team needs to put a certificate authority (CA) certificate on a tunnel.

**Which set of endpoints should new code call?**
Choose the Tunnels API, under `/v1/tunnels`. It supersedes the Admin API endpoints at `/v1/organizations/tunnels`. Existing code on the Admin API paths can keep working for now, because those endpoints remain available during a migration window. The Tunnels API is itself a research preview: it may change without a deprecation period, and each request needs the header `anthropic-beta: mcp-tunnels-2026-06-22`.

**Which operation adds the certificate?**
Use Create Tunnel Certificate, `POST /v1/tunnels/{tunnel_id}/certificates`, and fill in the path with the tunnel's `tnl_...` ID.

**Should I upload the gateway's server certificate or the CA certificate?**
Upload the CA certificate. The server certificate is the thing that gets checked: Anthropic verifies the gateway's server certificate against the registered CA when it terminates the inner TLS session.

**Can I send a bundle of several certificates in one request?**
No. The body parameter `ca_certificate_pem` must contain exactly one X.509 CA certificate in PEM encoding, and the string is limited to 8KB (maxLength 8192).

**Does the request include the CA's private key?**
It must not. The endpoint registers a public certificate, and private-key material is not allowed in `ca_certificate_pem`.

**How many CAs can one tunnel trust at a time?**
The ceiling is two non-archived certificates per tunnel. A team that wants two CAs on a tunnel makes two separate requests, one for each certificate.